A developer at an agricultural-sensor company is asked to move Claude safety data into a company-owned Google Cloud bucket. He doesn't know whether his organization has the feature or who is allowed to connect it.

Customer-owned storage on Google Cloud Storage requires access to Enterprise Frontier Safeguards (EFS), which is in beta. On Claude Platform, an organization with access sees it on the [Programs](https://platform.claude.com/settings/programs) page of the Claude Console with a **Configure** button. Setup also needs an Organization Admin in the Claude Console, the person who obtains the setup file and connects the bucket. On Claude Models on Google Cloud (Anthropic managed), that admin is someone who holds `roles/claude.admin` on the Google Cloud project whose organization will use the bucket. The developer should line up that person before starting.